**Create Skill Version with curl on the Claude API**

Create Skill Version is called on the Claude API at `https://api.anthropic.com/v1/skills/$SKILL_ID/versions`. The curl request below sets the content type to `multipart/form-data`, sends `anthropic-version: 2026-10-21`, passes the API key as a bearer token, and uploads a file through `files[]`, creating a new version of the skill whose ID is in `$SKILL_ID`.

```bash
curl https://api.anthropic.com/v1/skills/$SKILL_ID/versions \
    -H 'Content-Type: multipart/form-data' \
    -H 'anthropic-version: 2026-10-21' \
    -H "Authorization: Bearer $ANTHROPIC_API_KEY" \
    -F 'files[]=@/path/to/file'
```